**Q: We lean heavily on CLAUDE.md files. I believe Claude Code's HIPAA settings example leaves them alone even though it locks down customization. Correct?**

Correct. CLAUDE.md files and output styles aren't locked. Bundled skills, built-in agents, and hooks from plugins that managed settings force-enable also still load.

What the example does lock is where hooks, MCP servers, permission rules, plugins, skills and agents come from: they come from managed settings, the `managed-settings.json` an organization deploys. The keys responsible are `allowManagedHooksOnly`, `allowedHttpHookUrls`, `allowManagedMcpServersOnly`, `allowedMcpServers`, `deniedMcpServers`, `allowManagedPermissionRulesOnly`, `strictKnownMarketplaces`, `strictPluginOnlyCustomization` and `disableSideloadFlags`.